**Q: Zoom Virtual Agent on the web: what's the order of operations, start to finish?**

According to the virtual-agent skill in the Zoom plugin for Claude, the web lifecycle has six steps:

1. Inject the script with an API key and env.
2. Wait for readiness, through `zoomCampaignSdk:ready` or `waitForReady()`.
3. Register event listeners.
4. Execute control calls (`open`, `close`, `show`, `hide`, `endChat`).
5. Optionally refresh user variables with `updateUserContext()`.
6. Remove listeners during page teardown.

Step 5 is the only one that the skill marks as optional. Listeners appear twice in the sequence, since they are registered in step 3 and removed in step 6.